The design-critique skill in Anthropic's Design plugin (anthropics/knowledge-work-plugins) sets five principles for giving feedback. Be specific: say "The CTA competes with the navigation", where CTA means call to action, not "the layout is confusing". Explain why, by connecting feedback to design principles or user needs. Suggest alternatives, proposing solutions in addition to identifying problems. Acknowledge what works, because good feedback includes positive observations. Match the stage, since early exploration gets different feedback than final polish.